**When the bucket check doesn't run**

Waiting a few minutes and retrying is the first response to a message that Anthropic couldn't run the test on your bucket. Should the message return on repeated attempts, report it to your Anthropic account team. You may see it while connecting an Amazon S3 bucket in your own cloud account under the Enterprise Frontier Safeguards (EFS) beta, where it comes from **Test setup** in the Claude Console.